When a procedure goes wrong, a runbook written with Anthropic's Operations plugin offers several places to look. A Troubleshooting table matches each Symptom to a Likely Cause and a Fix. Rollback explains how to undo the procedure. An Escalation table lists the Situation, the Contact and the Method of reaching that contact. Runs of the procedure are logged in a History table by Date, Run By and Notes. All four belong to the template of the `/runbook` skill.